**Decision guide: Claude Doc, Design pages or Word file**

The `k12-lesson-plan-creation` skill in Anthropic's anthropics/k12-teacher-skills repository turns each document in `lesson.json`, the lesson's content file, into one of several formats. Its file `rendering/claude-artifact.md` gives Claude the rules below. A document's name settles nothing; its needs decide.

**Does the reader care about exact format and style?** If not, the document becomes a Claude Doc. Notes, a prep sheet and a plan an adult reads fall here.

**Do placement, spacing, font size or blank space matter, or must it print exactly as laid out?** Then it becomes Design pages, which are US-Letter pages on the lesson's Design canvas. A student worksheet and a sheet an adult completes by hand both qualify.

**Is it the observation template?** It becomes Design pages, since the teacher writes on it during class.

**Is Claude Docs functionality missing?** Every document becomes Design pages.

**Is the case unclear?** Design pages are the choice under uncertainty.

**Did the canvas fail?** If Claude can't create the canvas or can't write to it, every document becomes a Word file made with `rendering/docx.md`, and Claude does not mention a canvas to the teacher.

The choice between a Doc and Design pages also decides how a math figure is saved. On a Design page the figure is placed as an `<svg>` element. A Claude Doc takes an uploaded picture and not pasted SVG, and an SVG that is uploaded drops out when the Doc is exported to Word or PDF. For that reason a figure meant for a Doc is saved as a PNG.